**A bad domain slips in through a per-exhibit tool list**

Each exhibit in a museum's audio-guide studio gets its own research session, and the backend passes a fresh set of trusted sites every time. The developer tested the agent definition once and put error handling only there, so a typo in one exhibit's list crashes the job.

Claude Managed Agents validates `web_search` and `web_fetch` settings on four kinds of request:

1. Creating an agent
2. Updating an agent
3. Creating a session that supplies `tools`
4. Updating a session that supplies `tools`

On any of them, a format or limit violation, such as `https://example.com` in `allowed_domains` or a list of 65 domains, comes back as a 400 `invalid_request_error`. The studio's session calls supply `tools`, so they need the same 400 handling as its agent calls.